**Testing an upcoming MCP specification before hard freeze**

Developers of Model Context Protocol (MCP) clients and servers get half a month to try an upcoming specification and report problems before hard freeze, the point after which changes need a full Core Maintainer vote. They test with prerelease builds that Tier 1 SDKs publish 1.5 months ahead of release, covering the frozen scope. The accompanying notes say which specification release is targeted, what works, what gaps are known, and where feedback goes. This step is the SDK Beta milestone in SEP-3398, the MCP process proposal accepted 2026-10-14.